**Turns of reasoning lost: the ordering metric for a preserved-thinking migration**

"Turns of reasoning lost" is the score that sets the work order when a harness (the application code that assembles Claude API requests) is migrated to preserved thinking, where editing earlier history invalidates later `thinking` blocks on models such as Claude Fable 5.2. The score is computed per cause. Collect the conversations whose first-break diagnosis showed that cause's pattern, then add up their `distinct_dropped_blocks`. The replay probe, which replays test conversations and records the breaks, lists both inputs in its per-conversation summary. The cause with the largest total gets fixed first.